**Q: I assumed the Teamwork Graph CLI executable ships inside the plugin package. Correct? And how does login work?**

That assumption is mistaken. The Claude marketplace listing for Atlassian Teamwork Graph CLI states that no binary is bundled in the plugin itself. What the plugin does is install a command-line tool, which the listing describes as a lightweight CLI. Login is that CLI's job: it handles authentication via OAuth. From the user's side, you start the process by running `/twg-setup` after installing the plugin, which connects and authenticates with your Atlassian account. So the plugin carries no binary, and the CLI that it installs takes care of OAuth authentication.